**Do I have to restart Claude Code every time I tweak a subagent markdown file?**

Usually not. Claude Code watches `~/.claude/agents/` and `.claude/agents/`, the directories holding filesystem-based subagent definitions, and loads a new or edited file within a few seconds without a restart.

Three situations do call for restarting the session:

- The session was started with `--disable-slash-commands`, which turns off watching of these directories.
- The file sits under an added directory (the Agent SDK's `add_dirs` in Python or `additionalDirectories` in TypeScript, or the CLI's `--add-dir` or `/add-dir`).
- You run a version before Claude Code v2.1.329 and created the `agents` directory mid-session.